**Q: I administer our Claude apps gateway. A developer forwarded me a Claude Code `Gateway refused the request` error with a 403. Where do I start looking?**

Two sources of the 403 are worth separating. The first is the gateway itself: an access control rule on the Claude apps gateway returns a 403, and the gateway's audit log records it along with the reason. The second is the upstream behind the gateway: when the upstream denies authorization, the gateway passes that denial through.

Look up the request in the audit log to see whether an access control rule refused it and why. Ask the developer for the `API Error:` tail of the message too, because it carries the refusal the gateway returned to Claude Code. Having them sign in again won't change the result.